Every time Oskar's museum-guide chatbot records a visitor's question or an answer, he retypes the same nested dictionary by hand. The Python file is getting cluttered with brackets.

Because Claude on Amazon Bedrock stores no messages, Oskar's code has to keep the conversation list itself, and two small helper functions make that easier. One appends a message with the role "user", and the other appends the same structure with the role "assistant", which marks Claude's replies.

```python
def add_user_message(messages, text):
    user_message = {
        "role": "user",
        "content": [{"text": text}]
    }
    messages.append(user_message)

def add_assistant_message(messages, text):
    assistant_message = {
        "role": "assistant",
        "content": [{"text": text}]
    }
    messages.append(assistant_message)
```

Oskar now calls `add_user_message(messages, text)` when a visitor asks something and `add_assistant_message(messages, text)` when Claude answers. He sends the full `messages` list with each follow-up request.